Suppose a Claude Desktop session assumes a 1M-token window while the LLM gateway or the provider behind it accepts less. Once a request passes the real limit, it fails. Whether the session goes on to compact the conversation into a summary and try again depends on one condition: the gateway has to deliver the provider's too-long error to the session unchanged.